Writing a million tokens to the cache costs more than sending them as ordinary input on Claude Sonnet 5.5, and reading them back costs far less. Ordinary input is $2 per million tokens. A write is $2.50 for the 5-minute duration or $4 for the 1-hour duration, whereas a read is $0.10. These are the model's prompt caching rates, and a prompt needs at least 512 tokens to qualify.